**Our agent prototype works nicely, and I figured getting to production is mostly about polishing the prompt. Am I underestimating it?**

Anthropic's Applied AI team would say you are. That team works at the intersection of product, research and the customers building on Claude, and it reports seeing one pattern repeatedly: "infrastructure is what separates a prototype from a production agent." A good prompt isn't enough. The agent also needs somewhere to run the code it writes, credentials to reach your data, sessions you can observe, and infrastructure that scales with usage. The team adds that, all too often, teams burn development cycles on security, state management, permissioning and tuning the harness, meaning the loop and scaffolding around the model.